For a cost comparison, a data engineer named Kofi wants to run the default Haiku model uncached in Claude Code while his other models carry on as usual. The global switch, `DISABLE_PROMPT_CACHING`, is too broad, since it turns prompt caching off for all models.

Claude Code has four narrower environment variables, each set to `1`:

- `DISABLE_PROMPT_CACHING_FABLE` covers Fable models.
- `DISABLE_PROMPT_CACHING_HAIKU` covers the default Haiku model, wherever it runs.
- `DISABLE_PROMPT_CACHING_OPUS` covers the default Opus model.
- `DISABLE_PROMPT_CACHING_SONNET` covers the default Sonnet model.

Kofi works in Windows PowerShell and needs only the Haiku one:

```powershell
$env:DISABLE_PROMPT_CACHING_HAIKU = "1"
claude
```

He leaves `DISABLE_PROMPT_CACHING` unset, because it takes precedence over these per-model variables.